**Q: Mechanically, what happens when a self-hosted Claude Managed Agents server gets a token through workload authorization grants? Is the grant itself the access token?**

The grant and the access token are two separate things. Workload authorization grants, a beta feature, work in two moves.

First, your self-hosted Claude Managed Agents server signs a grant. A grant is a short-lived JSON Web Token (JWT), and the identity in it is the agent's. It does not identify a user.

Second, the server takes that grant to the authorization server that protects the MCP server and trades it for an OAuth access token. The access token that comes back is what lets the agent call the protected MCP server.